`PodcastLayout` is an example class in the Zoom plugin's immersive-mode guide for the Zoom Apps SDK. Its `start()` method enters immersive mode, draws a gradient canvas background and lays out participants, centering a single host or placing two side by side. It then listens for `onParticipantChange`, re-fetches participants and redraws. Its `stop()` method calls `closeRenderingContext()`.

```javascript
zoomSdk.addEventListener('onParticipantChange', async () => {
  const { participants } = await zoomSdk.getMeetingParticipants();
  await this.layoutParticipants(participants);
});
```